Two coworkers at a travel agency compare phones. Amara signed up for a paid Claude plan last week and tells Lucas to find the "Want more Claude?" card in Settings and tap "Upgrade." His Settings screen has no such card, and he wonders whether something is broken.

Nothing is wrong: Claude for Android can show a "Claude Pro" card in Settings instead of the "Want more Claude?" card. In that case Lucas signs up for the Claude Pro plan by tapping the button on the "Claude Pro" card whose label starts with "Get Pro plan." He then goes straight to following the payment instructions to complete the in-app purchase.

His route skips a step that Amara's included. After tapping "Upgrade" and "Pro," she chose monthly or annual billing and then tapped "Get Pro plan." From the "Claude Pro" card, Lucas moves to payment without that separate step.